"Where do I even put the display settings?" asks a student building a study-group site for a course project. He has a Zoom meeting showing on his page through the npm version of the Zoom Meeting SDK for Web, and he wants to adjust what the meeting window shows.

That npm version is Component View, the one that uses `ZoomMtgEmbedded.createClient()`. According to the UI customization reference in the Zoom plugin, a partner-built Claude plugin in anthropics/knowledge-work-plugins, Component View customization is passed in when the client is initialized:

```js
client.init({ customize: { ... } })
```

His settings go inside the `customize` object, in place of the dots. The most common option is `customize.meetingInfo`, which controls what shows in "meeting info" surfaces. For the object's details, the reference points to the Customize Object section of `meeting-sdk/web/component-view/SKILL.md` and the Key options snippet in `meeting-sdk/web/SKILL.md`.